**Q: Every Claude API call we make includes our full product manual. Is there a cheaper way, or should I leave it alone?**

You can move the manual behind a tool or a skill so that Claude retrieves individual sections on demand instead of receiving the whole text each time. Two situations argue for leaving it inline. The first is when most calls consult most of the manual anyway, since a document that sits in the cached prefix (the part of the prompt reused through prompt caching) is cheap. The second is when your eval shows misses on cases that hinge on rules the model now has to go looking for. In the workload in Anthropic's cookbook, wrapping the manual in a tool matched the cost of the configuration with explicit cache breakpoints and lost accuracy, so measure before committing.